After adding a special access rule for one contractor, a security analyst notices that the company-wide rules in the Claude for Office add-in no longer apply to that person. The cause is how `access_policies` works in the bootstrap response, the per-user JSON that a company-hosted endpoint returns when the add-in starts. This key is the per-user layer of the manifest key of the same name, and it replaces the manifest's array for that user instead of adding to it. The fix is to repeat any org-wide statements alongside the contractor's own.

Format matters too. The claude-for-msft-365-install plugin's bootstrap command specifies a native JSON array of allow/deny statements, passed as a real array and not as a string:

```json
"access_policies": [
  { "effect": "deny", "action": "addin.access",
    "resource": { "type": "open_file",
      "identifiers": [{ "type": "mip_label_guid", "equals": "<guid>" }] } }
]
```